Sending only new messages and caching the prompt are separate matters in the Claude Messages API. A message thread (beta) gives you the smaller uploads with or without caching, but a thread alone caches nothing. One route to prompt caching is adding your own cache breakpoints. The other is an optional field at the top level of the request, which asks for caching on each turn of the thread. That field is `cache_control`:

```json
"cache_control": {"type": "ephemeral"}
```